**I made a file named `HEAD` in a test folder, and it vanished after Claude ran a shell command. Is my disk failing?**

More likely this is Bash sandboxing in Claude Code, the feature that runs Claude's shell commands in a sandbox limiting where they can write and which hosts they can reach. After a sandboxed command ends, Claude Code can rename or delete a new entry called `HEAD`, `objects`, or `refs`, and that includes entries you created yourself. Those three names can make a folder look like a bare git repository. The same kind of deletion can hit a new `.git` file or an empty `.git` folder. For a deleted file like yours, close the Claude Code sessions in the folder that held it, then create it again.